An astronomy club's site posted an error to volunteers each time a draft of the monthly observing guide didn't pass review. Minutes later a better draft would pass, and the alert looked foolish.

The site was treating a normal step as a failure. Outcomes in Claude Managed Agents (beta) run an iterate, grade, revise loop: the agent produces the guide, and a separate grader scores it against a rubric. Each verdict arrives as `result` on `span.outcome_evaluation_end`.

A verdict of `needs_revision` sends the agent into another iteration, with the grader's per-criterion gaps fed back to it. The client can simply keep watching. A verdict of `satisfied` is terminal for that outcome and puts the session in `idle`, which is the moment to publish the guide. The other terminal results, `max_iterations_reached`, `failed` and `interrupted`, need their own handling.